**Watching an agent work while building a workflow**

A developer building a new workflow on Claude Managed Agents benefits from seeing what the agent does as it happens: which tool it calls, what text it has produced so far, and when the session changes state. Those events can arrive the moment the server emits them, provided the client accepts keeping a server-sent events (SSE) connection open for a long time. This approach is session event streaming, available in the Python SDK as `client.beta.sessions.events.stream`.